To give Amazon Bedrock example conversations for finetuning Claude, you write each conversation as its own JSON object and place one object per line in the file. Expanded for reading, a single line contains:

```
{
  "system": "<optional_system_message>",
  "messages": [
    {"role": "user", "content": "user message"},
    {"role": "assistant", "content": "assistant response"},
    ...
  ]
}
```

A file built this way, with one JSON object per line, is called JSONL. The Claude Cookbook tutorial for finetuning Claude 3 Haiku, published in August 2024, states that the Bedrock dataset needs to be in this format.